**We've grown to around 60 tools spread over five MCP servers. Is there a recommended setup at that size?**

Consider deferred loading paired with tool search. For large tool sets on the Claude Messages API's MCP connector (beta), meaning dozens of tools across several Model Context Protocol (MCP) servers, you can enable `defer_loading` on the MCP toolset and use it together with the Tool search tool. The combination surfaces only the tools relevant to each query.

The toolset side looks like this:

```json
{
  "type": "mcp_toolset",
  "mcp_server_name": "mcp-server-2",
  "default_config": {"defer_loading": true}
}
```

Every server has its own `mcp_toolset` entry in `tools`, so you decide server by server which ones get the setting. It is an option to weigh, not a requirement.